**Sales skills in Anthropic's Small Business plugin: what each one connects to**

The Small Business plugin from Anthropic includes a router skill, `smb-router`, that consults a connector map before recommending a skill. A connector is a link to an outside tool such as HubSpot or Gmail. In the map, "required" means required for the connected path only, since every skill also has a fallback that works with no connectors.

Finding leads and sorting them have different needs. The `lead-finder` skill runs its connected path on Apollo or Clay, can also draw on HubSpot, and otherwise works from web research plus a customer CSV. For `lead-triage`, HubSpot is the requirement. Apollo, Calendar, Clay, and Gmail or Microsoft 365 are optional, and a pasted or uploaded lead list serves as the fallback.

Two skills depend on mail. `outreach-composer` needs Gmail or Microsoft 365 and can add Apollo, Clay, HubSpot and Mailchimp. Without connectors it is draft-only, and the owner pastes the text anywhere. `speed-to-lead` needs HubSpot together with Mail (Gmail or Microsoft 365), accepts Calendar and RingEx Chat as extras, and falls back to forwarded or pasted inquiries.

`crm-autopilot` is gated on a category of tool, a CRM, which any of HubSpot, Monday.com, Salesforce or Zoho CRM satisfies. Its optional connectors are Calendar, Notion, RingEx Chat, Trello and Zoom, and an owner with none gets a built-in spreadsheet CRM.

The `/call-list` command starts once HubSpot is connected. Mail (Gmail or Microsoft 365) adds email context, Google Calendar adds the calendar blocks, and Apollo or Clay adds company fit. That last addition is metered, and the owner is asked about it once.